HTTPS on port 443 is how Claude Desktop connects to Anthropic. Before the HIPAA configuration is applied to a Claude Enterprise organization, the administrator opens the proxy and firewall to the Anthropic hosts named in the Desktop network access requirements, so that members' computers are ready to run Cowork locally in Claude Desktop. All three of the following hosts from that list are necessary for the Cowork (local mode) setup: `downloads.claude.ai`, `api.anthropic.com`, and `claude.ai`.